A security engineer at a logistics company opens Claude's Security posture page every Monday and copies sign-offs into a spreadsheet, so the team can see who accepted which risk. She would rather have those changes land next to the company's other alerts.

The Compliance API's Activity Feed already carries them. An attestation is the value that someone records for a security control: Completed, Accepted risk, or attested as Failed. The feed records changes to attestations as activities of type `org_security_control_attestation_updated`, and these can be ingested into a security information and event management (SIEM) system. Her pipeline can select them by type:

```python
def is_posture_event(activity):
    return activity.get("type") == "org_security_control_attestation_updated"
```

The Python function takes one activity already parsed from JSON. Matching activities go on to the SIEM, replacing the weekly copying of changes.